The Workspace object, marked `"type": "workspace"`, is what the Claude API's beta Create Workspace endpoint (`POST /v1/organizations/workspaces`) returns with HTTP 200 on success. Its fields include `id`, `name`, `created_at`, `archived_at`, `compartment_id`, `data_residency`, `display_color`, `external_key_id`, `tags` and `user_profile_id`. This excerpt shows a few of them with example values:

```json
{
  "id": "wrkspc_01AbCdEfGhJkLmNpQrStUvWx",
  "created_at": "2024-10-30T23:58:27.427722Z",
  "display_color": "#6C5BB9",
  "name": "Workspace Name",
  "type": "workspace"
}
```